# Questions about the sandbox on Claude Desktop SSH hosts

**What creates the sandbox in an SSH remote session?**
Two Claude Desktop keys, `allowedEgressHosts` and `allowedWorkspaceFolders`, produce a network and filesystem sandbox on the host, where Claude Code runs. The first is delivered as Claude Code managed settings. The host must have Claude Code's sandbox dependencies; otherwise commands run unsandboxed, unless the administrator refuses such sessions.

**What does it do for a read-only folder?**
A read-only folder is an `allowedWorkspaceFolders` entry with `mode` set to `ro`, supported from Claude Desktop 2.31226.0 on Linux and macOS hosts. A running sandbox keeps commands from Claude's Bash tool from writing there. It exempts commands named in `sandbox.excludedCommands` and any path that includes a double quote or one of `* ? [ ] ( ) { } | +`.

**Are symbolic links safe to list?**
The sandbox may not stop commands in a folder listed through a link, so read-only folders belong in the list by real path, outside writable entries. Claude Desktop also omits certain links, such as one inside another listed folder, and won't start a session where only such a link grants access. For an ordinary working folder, meaning not a home, a folder containing a home, or a hidden folder in a home or anything inside one, list the real folder.

**Can the host's own settings switch this off?**
Yes. When a Linux or macOS host has Claude Code managed settings, Claude Code disregards the read-only rules and the sandbox settings that come with them unless `parentSettingsBehavior` is `"merge"` in those settings. Claude Desktop 18.19841.0 or later then enforces `mode` for Claude's file tools only. Even under `"merge"`, the host's value prevails in a conflict: `sandbox.enabled` set to `false` leaves shell commands outside the sandbox.